**Q: With Claude Code sessions getting longer and heavier on context, cache misses must be going up, right?**

They went down. Anthropic acknowledged that the trend toward longer, higher-context sessions would lead you to expect a higher rate of cache misses, but it reported the opposite: Claude Code input that misses the cache decreased by more than 50%. A miss is input that isn't read from cache. Anthropic said this result is less specific to Claude Opus 5.5 and more the product of many Claude Code features it added over the preceding six months.